**Pre-release checklist for an application built on the tool runner**

Run through these items before shipping code that uses the beta tool runner from Anthropic's SDKs, the helper that executes tools when Claude requests them.

- [ ] **Does Claude need to keep working during a slow tool call?** If so, replace the runner. That behavior comes from async tools, a Messages API feature used with a loop you write yourself. The runner doesn't support it and makes Claude wait for each tool's result.

- [ ] **Do test runs contain `Error: Tool 'wait' not found`?** This is the runner's response to an unknown tool. It appears when the wait tool of the async tools feature is called under the runner, and it points to the same fix: a hand-written loop.

- [ ] **Is the iteration cap set, and spelled for your language?** The cap applies only if you set it. The option is `max_iterations`, written `maxIterations` in PHP and C#, `MaxIterations` in Go, and `.maxIterations()` in Java.

- [ ] **Does the output code select text blocks?** A final message carries a list of content blocks, not a bare string. PHP tests `$block->type === 'text'`, Python `block.type == "text"`, TypeScript `block.type === "text"`, and C# calls `block.TryPickText(out var textBlock)`.

- [ ] **For Java, is each tool on the params builder, and is text read per block?** Compare with this shape, where `getWeather` and `calculateSum` are your tools and `finalMessage` is the last message the runner yielded:

```java
BetaToolRunner runner = client.beta().messages().toolRunner(
    MessageCreateParams.builder()
        .model(Model.CLAUDE_OPUS_5_6)
        .maxTokens(1024)
        .addUserMessage("Weather in Seoul? And 5 + 18?")
        .addTool(getWeather)
        .addTool(calculateSum)
        .build());
// ...
for (BetaContentBlock block : finalMessage.content()) {
    block.text().ifPresent(textBlock -> IO.println(textBlock.text()));
}
```